**The client's role in MCP 2026-07-28**

The client starts every interaction in the 2026-07-28 revision of the Model Context Protocol (MCP) specification. It sends two kinds of JSON-RPC message: requests and notifications. The server answers each request with a JSON-RPC response, which is either a result or an error. Before that response, the server can optionally send notifications scoped to the request it is handling.